Approval is a step that a project MCP server needs in Claude Code before its tools appear. Adding the server to the project's configuration, which lives in `.mcp.json` at the repository root, isn't enough by itself. If you haven't approved the server, or you rejected it when Claude Code asked, its tools stay absent. Approving the server resolves this.